`time_bucket_width` values `1h` and `1m` aren't supported when a Usage and Cost Analytics API report groups by project or project tag and also by one or more other dimensions, such as `model`. Such a request works with `1d` or no width set, covers up to 3 days, and can group by up to 5 project tags. Other dimensions are all those except `claude_project_id`, project tags, `cost_type` and `token_type`. The beta header is `analytics-usage-cost-2026-08-24`.